**Q: I just started grad school. When should I talk with my mentors about how my project will be judged? Does Anthropic's bio-research plugin have a view?**

It does, and the advice is to do it early. The plugin's Optimization Function Selection skill lists "Articulate Early" among its key principles and spells it out as "Discuss with mentors before you're 2 years in." The thing to discuss is your evaluation framework, meaning whether the work should be judged as basic science, technology development, invention or a custom type, and on which two axes. The skill's reasoning is that explicit framing prevents years of misalignment. It offers an opener for the conversation: "I want to make sure we're aligned on how this should be evaluated."